**Timeline: Archiving a Store While a Session Is Running**

What happens to a live agent when its memory store is archived? This sequence follows one store in Claude Managed Agents, where memory stores are a public beta. A store (`memstore_...`) is a set of small text documents owned by the workspace, so several sessions can use it over time.

**09:00.** A Python service starts session A and attaches the store:

```python
session = client.beta.sessions.create(
    agent=agent.id,
    environment_id=environment.id,
    resources=[
        {"type": "memory_store", "memory_store_id": store.id}
    ],
)
```

The store is mounted in the container as a directory. The system prompt carries a note about the mount, and the agent reads and writes there with its usual file tools.

**10:30.** An operator archives the store.

**10:35.** Session A is still attached, because archiving does not break existing attachments. The agent tries to save a new note, and the store rejects it: an archived store accepts no new memory writes.

**11:00.** The service tries to start session B with the same entry in `resources`. An archived store cannot be attached to new sessions.

**11:15.** The operator looks for a way to reverse the step and finds none, since unarchiving is unsupported. Updating the store is ruled out, and so is creating or updating its memories.

**11:30.** Through the API, the operator reads the memories to see what the store held. Deleting memories, redacting past versions (the immutable snapshots recorded for each change) and deleting the whole store all remain possible.